Deleting or retrieving Claude content by API, auditing what happened in an organization, and routing events into other tools are all handled by one interface, the Compliance API. Its intended users are security, legal, and compliance teams. A team planning content retrieval should first confirm that the content is Claude Enterprise data, because nothing else comes back from the content endpoints (the ones for chats, files, projects, project attachments, and sessions).